A Claude session that has worked out how to build a project can spare later sessions the same search by writing the commands into CLAUDE.md, the project's memory file. A short line per command is enough, for example noting under a Build heading that `npm run build:dev` is a fast dev build with no minification while `npm run build:prod` is the full production build with optimization. This advice on recording commands and workflows appears in the CLAUDE.md Update Guidelines of the claude-md-improver skill, from Anthropic's CLAUDE.md Management plugin.